The pia-generation skill in Anthropic's claude-for-legal privacy-legal plugin includes a check for regimes that regulate disclosures, such as CCPA/CPRA and other US state privacy laws. Claude is told to examine whether any data flow looks like a "sale," "share," or other regulated disclosure under the currently operative statutory definitions. The skill singles out third-party advertising as "a recurring trap" and says to research whether it falls within the regulated category for the applicable regime.